Counting eval runs has become confusing for a developer tuning a genealogy research assistant on the Claude API, who fears paying for three more rounds after all the testing so far. A measured latency search, a staged comparison of many speed changes, asks for three full passes for the baseline (the current setup) and for each of its two results (the fastest eligible setup at no more than today's cost, and the fastest within the cost limit). A full pass covers the whole eval, less any tasks set aside. The three are not all extra. The final re-run is one of them, and a pass made to remove each kept change counts for every configuration that ran in it. A result that appeared in two earlier full passes, removal passes included, reaches three with the final re-run.